Explicit criteria, each gradeable on its own and written in Markdown, are mandatory for every outcome in Claude Managed Agents (beta). They can travel inside the `user.define_outcome` event as `{"type": "text", "content": ...}`. When many sessions need identical criteria, a single upload with `client.files.upload(...)` avoids resending the text, and each event points to it with `{"type": "file", "file_id": ...}`. Either object is the value of the required `rubric` field.